Accepting, declining or cancelling are the three actions a TypeScript Agent SDK hook can name in its answer to an elicitation event. The choice is written in the optional `action` field, and an optional `content` record with string keys can accompany it. Two hook events allow this pair in `hookSpecificOutput`: `Elicitation` and `ElicitationResult`.

```typescript
{
  hookEventName: "ElicitationResult";
  action?: "accept" | "decline" | "cancel";
  content?: Record<string, unknown>;
}
```